The detail view of `ant beta:sessions connect` adds three kinds of information to the terminal transcript of a Claude Managed Agents session: tool inputs and results, token usage, and status events. Ctrl+O switches it on and off while attached. Anthropic's `ant` CLI also accepts `--verbose`, abbreviated `-v`, to begin with the detail already expanded.

```sh
ant beta:sessions connect sesn_011CZkZAtmR3yMPDzynEDxu7 --verbose
```